**Q: Am I right that with the Fingerprint connector for Claude I can just ask questions, and skip clicking through dashboards to match up events by hand?**

That matches what Fingerprint claims. Its Claude marketplace listing for the Fingerprint MCP Server says that users can query Fingerprint's device intelligence data conversationally, with "no dashboards or manual correlation required." The data in question is the set of signals Fingerprint captures, such as bot detection, VPN usage, browser tampering and visitor behavior. A user types a question, Claude queries that user's Fingerprint workspace, and, according to the listing, insights come back in seconds. Both the speed and the absence of manual correlation are Fingerprint's own description of the connector.